`xhigh` and `high` are the effort levels to use in a coding product on Claude Opus 4.8 when the goal is both performance and token efficiency. Effort is the parameter that trades intelligence against token spend. Two product choices go with it: add autonomous features such as an auto mode, and reduce how many human interactions users must provide. Fewer interactions come with a condition, which is that the first human turn specifies the task, the intent, and the relevant constraints upfront.